At-least-once delivery is the rule for spans that the Claude API sends to an OpenTelemetry destination, the OTLP endpoint configured to receive them. Under this rule, a destination can receive the same span more than once. To remove the extra copies, match spans on two values: the trace ID and the span ID. Records that share both values are the same span.